Removing the proxy variables does not give a process sandboxed by Anthropic Sandbox Runtime (srt) on Windows a direct route out: such a connection is stopped at the kernel. For connections the process makes itself, the JS HTTP/SOCKS5 proxies in the proxy port range are the only way to the internet. The protection is not total. Two gaps remain for tokens a sandboxed process can put on a thread, in addition to traffic carried by system services, because only nameable identities are blocked and the rest pass. srt calls this Windows Filtering Platform mechanism the fence.